Capabilities, speed, and cost are the three criteria to weigh before choosing a Claude model on Claude Platform. Capabilities means the features and abilities that the application needs from the model. Speed means how quickly the model has to respond inside that application. Cost means the available budget, and it covers two stages: usage during development and usage in production.